**Escalation timeout (On-Call Kit)**

The escalation timeout in the ONCALL.md template of Anthropic's On-Call Kit governs a page-severity finding that no human acknowledges. After a team-set `{{N minutes}}`, the finding escalates to the next handle up the ladder. The policy states: "One escalation only — never a loop." An acknowledgment has a strict meaning. It must be an explicit affirmative from a person, such as "ack", "on it", or a reaction the team has designated. Bot posts, alert traffic and passive emoji do not count as acknowledgments.